Three descriptions among the partner destinations for Claude OpenTelemetry traces center on observability and are easy to mix up. "Observability platform for the new shape of software" belongs to Honeycomb, "observability built for the age of AI" belongs to Dynatrace, and "intelligent observability platform" belongs to New Relic. Traces of requests made through the Claude API or the Anthropic SDK can go to any of them, because each accepts OTLP, the OpenTelemetry Protocol.